An editor on a research publishing desk is planning her proofreading time for a first-time report on a company. She needs to know which parts arrive as earlier text and how long each one is.

In the initiating-coverage skill, part of the equity-research plugin in Anthropic's financial-services repository, Task 5 (Report Assembly) reuses nine parts of the Task 1 company research document verbatim:

- company description: 800-1,200 words
- company history: 800-1,200 words
- management bios: 1,000-1,400 words
- products & services: 700-1,000 words
- customers & GTM (go-to-market): 500-700 words
- industry overview: 800-1,200 words
- competitive landscape: 700-1,000 words
- TAM analysis: 500-700 words
- risk assessment: 600-900 words

The skill reuses them because it regards the Task 1 research as already professional, substantive analysis.